**Continuing a stopped reply by hand on a message thread**

A reply on an Anthropic TypeScript SDK message thread (beta; the server keeps the conversation) can be continued when it has a resumption token, provided `resumption` is enabled along with the `resumption-2026-10-08` beta. The right call depends on what stopped. When the tool loop was running, repeat `thread.toolRunner()`. In the other case, make an empty `thread.send()` call with no messages.

```ts
await thread.send();   // resumes a reply that has a token
thread.toolRunner();   // use this instead if the tool runner stopped there
```